Halfway through a long hike, Lars listens to Claude explain local geology on his phone, but the speech stutters and drops out mid-sentence. His signal comes and goes, a video editor is open in the background, and his battery is low.

Each of those matches a recommended check for choppy audio in voice mode, Claude's beta spoken-conversation feature on Claude Mobile, Claude Desktop and the web. Lars should look at his internet connection first, because voice mode works best when the connection is stable. Next, he should close other apps that may be consuming significant system resources. Finally, he should make sure the phone has enough charge, as processing voice draws more power than text. If he types for a while instead, the conversation's context carries over.